**Claude Code's task summary and why it needs checking**

The summary that Claude Code gives after finishing a task in your codebase is often succinct. Underneath that brief description there can be a variety of changed files, with edits ranging from small to major. The session that wrote the code and explained it is often not the highest-quality judge of that code. Good practice therefore has two steps: look at every change yourself before you keep it, and then have Claude review the change again from a clean context, meaning one that carries none of the current session's history.